**I just took over our Claude Desktop rollout. Is there a setting that decides whether staff can bring in their own plugins, or add plugin marketplaces that we didn't pick?**

There are two settings, one for each case. Claude Desktop v1.37937.0 (2026-08-25) added both as boolean managed configuration keys. `userPluginMarketplacesEnabled` controls whether user-added plugin marketplaces are allowed, and `userPluginUploadsEnabled` controls whether user-added plugins are allowed.

Those are the names for MDM deployment by plist or registry. In JSON configuration, which covers a local file or bootstrap remote configuration, the names stay the same and both go inside the `plugins` object:

```json
{
  "plugins": {
    "userPluginMarketplacesEnabled": false,
    "userPluginUploadsEnabled": false
  }
}
```

That example disallows both.